The costly kind of duplicate in a Xero ledger is the one that has been paid once and is about to be paid a second time. Catching it, along with pairs where neither copy is paid yet, means searching bills and invoices instead of bank lines. A match needs the same contact, the same total and a gap within 5 days, with any payment already made falling inside that window. These are the criteria Claude follows under month-end-prep, a skill in Anthropic's small-business plugin.